**Q: Was the Diode Computers project only a benchmark? I had the impression Anthropic measured Claude on circuit boards and left the models untouched.**

The project went beyond measurement and into training. Anthropic wrote on December 12, 2025 that it worked with Diode Computers to introduce improvements into the training of Claude Sonnet 4.5 and subsequent Claude models, so that they would better auto-generate reference designs for circuit boards. A reference design is a schematic of a chip along with the components it needs to operate. Anthropic presents this step as resting on two things it had established with Diode: a well-defined task, and clear criteria for judging success and failure on that task.